Upgrade first, enable second: that is the order for a Claude Managed Agents project that wants its agent to keep going during tool calls. Whatever serves the calls, if it is `EnvironmentWorker` or the session tool runner, must be updated ahead of the switch. The SDK or `ant` CLI that creates the session should be at its latest version too, because an older one has no `async_tools` field to set.